To confirm their role, seat tier, or organization in Claude for Government, a user signs in to the web portal and opens their own account pages, known as the Account portal. Name and email address appear alongside those values, so identity and access can be checked in one place. All of this information is on the tab named **Account**.